A client pacing its calls to the Claude API can learn from response headers how many more requests it can send before it is rate limited; that count is in `anthropic-ratelimit-requests-remaining`. The ceiling for any rate limit period is reported as `anthropic-ratelimit-requests-limit`. The moment at which request capacity is back to full comes as an RFC 3339 timestamp in `anthropic-ratelimit-requests-reset`.